Skill uploads on the **Plugins** card arrived in Claude for Government release 2026.11.24.1, which let an administrator add one skill from a `.skill` file or from a zip of the skill's folder. Release 2026.12.02.1 made a breaking change to these uploads: the card began refusing files with more kinds of invisible text, and files with a carriage return that has no line feed after it, as in old Mac line endings. Skills that had already been added stayed as they were.